A logistics company has Claude crunch years of shipment records in a sandbox to find slow routes. Claude tends to pack the loading, cleaning and aggregation into one long block of code, and the developer has been pasting a warning about run time into every system prompt in the hope that Claude splits the work.

The Claude API's code execution tool has a version that states the limit to Claude. A cell, meaning one block of code that Claude runs, has a 90-second execution time limit. Version `code_execution_20260521`, released June 11, 2026, discloses that per-cell limit in the tool description, so Claude can budget long-running cells. To adopt it, set the tool's `type` to this version:

```json
"type": "code_execution_20260521"
```

No beta header is required. With the 90-second figure in the tool description, the developer's hand-written reminder about the limit becomes redundant.